**Q: I'm on a Team plan at work. Is picking a model for Claude Duet only for individual subscribers?**

No, Team plans are included, with a condition. Anthropic's Claude changelog announced on December 21, 2026 that users can now choose a model and an effort level for Claude Duet. The choice is available on Pro, Max, and Ultra plans, and it is available on Team plans when the organization's settings allow it. For someone on a Team plan, then, whether the model and effort options can be used depends on how the organization has configured its settings. The announcement attached that organization condition to Team plans and listed Pro, Max, and Ultra without it.